**Q: I repair boards for a living. What would I give Wrench Board, and what does it do with it?**

You drop in a schematic and a boardview, then describe the symptoms. From those inputs the Wrench Board agent creates a unified electrical graph and reasons over it. It points to the exact pad to probe, reads measurements and updates its hypotheses, continuing until it diagnoses the issue. Alexis Chapellier built Wrench Board to help independent technicians figure out complex repairs, and it took second place in Anthropic's Built with Opus 4.7 Claude Code hackathon.